**`--allowedTools`, `--disallowedTools` and denied tools in Claude Code**

`--allowedTools` and `--disallowedTools` are Claude Code command line arguments, and they don't have equal power against other settings. `--allowedTools` can't override a deny in managed settings, because a tool denied at any level can't be allowed by another level. `--disallowedTools` can add restrictions beyond the ones managed settings define. This precedence governs settings files and command line arguments only. Whether a deny rule holds over a mod you install is a separate question.